In a screenplay-drafting tool, a scene sometimes ends mid-thought, and the response carries nothing the developer can send back to pick it up. The tool already uses Resumable Messages, the Claude Platform beta (header `resumption-2026-10-08`) that resumes an unfinished turn with a resumption token.

With an unfinished turn and no usable token, three routes remain:

1. **Retry** an earlier resuming request from the turn, using that request's own token and blocks.
2. **Start again** with a request that has no token and omits the turn's blocks.
3. **Ask Claude to continue** by adding a `user` message after the complete blocks.

Two cases need a check first. A response that stopped with `end_turn` or `tool_use` has separate steps for that stop reason. And when the long script has filled the context window, the developer shortens the conversation and then starts again.